A property manager attaches last year's rent roll to a live agent conversation by mistake and wants a "remove" button for it. The PHP developer behind the tool is unsure which identifier goes where, since the call that attached the file took the conversation's ID first.

Claude Managed Agents treats an attached file as a resource on a session, the running conversation with an agent. To detach one, the Claude PHP SDK offers `delete` on `$client->beta->sessions->resources`. Here the resource ID is the positional argument, and the session ID goes in the named `sessionID` argument:

```php
$resource = $client->beta->sessions->resources->add(
    $session->id,
    type: 'file',
    fileID: $file->id,
);

// Detach it again
$client->beta->sessions->resources->delete($resource->id, sessionID: $session->id);
```

The value to keep for the button is `$resource->id`, which looks like `sesrsc_01ABC...`.